Quentin Durr left an 18-year banking career to go all in at the growth systems company he co-founded. During the Claude SMB Tour, Anthropic's workshop series for small business owners, he told Anthropic: "I've used AI models for years, but it wasn't until skills and connectors came along that I found real use cases in my actual work." Lina Ochman, Anthropic's Head of U.S. SMB, quoted him in her article of September 10, 2026.